**Profiling a slow Claude API agent. What am I supposed to look for when I read the code?**

Open the request-building code and the agent loop, and answer four questions:

- What does each call send, and is it cached?
- How many calls does one task make, and what happens between them?
- What does the model write, thinking included?
- What does the user see in the meantime?

These are structural facts, and the code is the only source for the ones that no log shows. Reading it is unbilled, so you can do this before any paid timing run. The answers point toward specific levers: a long prompt read again on every call suggests prompt caching, for example.